**Our hosted MCP server uses a fixed bearer token, no OAuth. How do I give Claude Code the token?**

Pass it as a header when you register the server. A Model Context Protocol server that authenticates with a static token takes that token at add time, through the `--header` option of `claude mcp add`:

```bash
claude mcp add --transport http <name> <url> --header "Authorization: Bearer <token>"
```

Replace `<name>` with a label of your choosing, `<url>` with the server's address, and `<token>` with your token. This differs from OAuth services like Sentry, where you add only the URL and then sign in through the browser by choosing `Authenticate` in the `/mcp` panel.